**Form layout analysis step in an Agent Skill**

Form layout analysis is an example of Skill instructions that use Claude's vision capabilities on inputs that can be rendered as images. It begins with a conversion:

```bash
python scripts/pdf_to_images.py form.pdf
```

Claude then analyzes each page image to identify form fields, seeing their locations and types visually. The `pdf_to_images.py` script is not supplied, so the author of the Agent Skill has to write it.